**`error.type` versus SDK error types**

`error.type` is the label in a Claude API error body, such as `overloaded_error`, but it doesn't decide which error type an Anthropic SDK uses. The SDKs go by HTTP status and error code. A 503 whose type is `overloaded_error` is therefore handled as a 5xx, not as a 529. To branch on the label, read the error's `type`, spelled `Type` in C#, `Type()` in Go, `type()` in Java, `getType()` in PHP, and `error_type()` in Rust.